**What Claude Code looks for before a deletion command runs**

An `rm` or `rmdir` aimed at the root of the filesystem, at your home folder, or at the directory you are working in gets inspected by Claude Code ahead of execution. The directories guarded this way are called critical paths. Some commands can slip past the inspection, so a session that needs an operating-system control, such as Claude Code's sandboxing, still needs it even though the critical-path check exists.